**Choosing a time limit in the Anthropic Go SDK: a decision guide**

The Go SDK for the Claude API has several time controls, and each answers a different question.

**Does the response take a long time to generate?** Consider streaming it with `client.Messages.NewStreaming()`. Setting `MaxTokens` high on a non-streaming call keeps a connection waiting, and certain networks cut idle connections, so the request can fail or time out before any answer arrives.

**Will the 10-minute defaults cut a stream short?** Not by total length. One default ends a non-streaming Messages attempt at 10 minutes. The other is the default HTTP client's 10-minute ceiling on waiting for response headers, which holds for all Claude API requests. Both apply per attempt, and neither caps how long a stream runs overall.

**Must the entire operation finish by a deadline?** Pass a context with a timeout, such as one from `context.WithTimeout(context.Background(), 5*time.Minute)`. It spans the whole call with retries included and is not reset when the SDK tries again.

**Should each attempt get its own limit?** Add `option.WithRequestTimeout(20*time.Second)`, or another duration, which sets the per-retry timeout.

**What if a stream starts and then goes silent?** By default, a started stream fails once 5 minutes pass with no data. `option.WithStreamIdleTimeout()` changes that threshold on the client or on one request, and `0` removes it.

| Goal | Control |
|---|---|
| Limit the whole call, retries included | Context with a timeout |
| Limit each attempt | `option.WithRequestTimeout()` |
| Limit silence within a started stream | `option.WithStreamIdleTimeout()` |

For example, this client never fails a stream for idleness, so a context deadline is the way to bound its calls:

```go
client := anthropic.NewClient(
	option.WithStreamIdleTimeout(0),
)
```